**`rule_id` when no credential field is present**

`rule_id` lets you match a Claude Tag rule event in the Activity Feed to a Bundle credential that the event does not name. Find the `ccr_agent_proxy_rule_created` event with the same `rule_id`, if the feed recorded one, and read `injected_credential_id`. An unset value indicates a domain entry. If a later `ccr_agent_proxy_credential_rotated` event has that ID in `previous_credential_id`, the credential's new `id` is in that event's `credential_id`.